# Code review: the "previous page" request for Workspace members

The change under review adds backward navigation to an admin tool that calls the Claude API's List Workspace Members endpoint. `LAST_ID` holds the `last_id` value of the page on screen.

```bash
curl "https://api.anthropic.com/v1/organizations/workspaces/$WORKSPACE_ID/members?before_id=$LAST_ID" \
    -H 'anthropic-version: 2026-10-21' \
    -H "Authorization: Bearer $ANTHROPIC_API_KEY"
```

**Comment 1: the parameter is right.** `before_id` is the optional cursor for going backward. Given an object's ID, the endpoint returns the page immediately before that object.

**Comment 2: the cursor value is wrong.** `last_id` marks the end of the current `data` list, and its role is to be passed as `after_id` when fetching the next page. For the previous page, use `first_id`, the first ID in `data`. The two pairings are `first_id` with `before_id` and `last_id` with `after_id`. Please save `first_id` as `FIRST_ID` and change the request:

```bash
curl "https://api.anthropic.com/v1/organizations/workspaces/$WORKSPACE_ID/members?before_id=$FIRST_ID" \
    -H 'anthropic-version: 2026-10-21' \
    -H "Authorization: Bearer $ANTHROPIC_API_KEY"
```

**Comment 3: read `has_more` by direction.** The change description says the "next" button will be enabled whenever `has_more` is `true`. That boolean refers to the direction of the page that was requested. On a response to a `before_id` request, `true` means additional results exist further back, so it should drive the "previous" button there.

**Comment 4: handle null.** `first_id` can be a string or null, so check it before placing it in the URL.